A fundraising coordinator at an animal shelter types "write something about our adoption weekend" and wonders what else she should have said. She is using the draft-content skill from the marketing plugin in Anthropic's anthropics/knowledge-work-plugins repository.

The skill tells Claude to gather six inputs and to ask for any that are missing before proceeding:

1. Content type, such as a blog post or press release.
2. Topic, meaning the subject or theme.
3. Target audience, described by role, industry, seniority and pain points.
4. Key messages, which are 2-4 main points or takeaways.
5. Tone, such as authoritative, conversational, inspirational, technical or witty.
6. Length, as a word count or format constraint such as "1000 words", "280 characters" or "3 paragraphs".

Tone is optional if a brand voice is configured. Her request gave only a topic, so under these instructions Claude asks for the rest before drafting.